**CrowdSec skill for Claude: bouncer deployment**

The CrowdSec skill for Claude, a plugin in the Claude marketplace, includes bouncer deployment in the operational lifecycle that it covers for the CrowdSec Security Engine. Its listing names seven targets for a CrowdSec bouncer: iptables, nftables, nginx, traefik, caddy, haproxy and apache. One of the listing's example prompts asks for such a deployment: "Install CrowdSec and set up the nginx bouncer".